# Where the Claude Agent SDK finds project instructions

An agent built with the Claude Agent SDK can carry standing knowledge about a codebase: coding conventions, build commands, architecture decisions and instructions. That knowledge lives in `CLAUDE.md` files and in rule files matching `.claude/rules/*.md`. If the setting sources option (`settingSources` in TypeScript, `setting_sources` in Python) contains `"project"`, the SDK places these files in context when the session begins, and the conventions no longer need restating in each prompt.

The paths below use `<cwd>` for the working directory, which is the value of the `cwd` option or, when that is unset, the process's current directory.

**The `"project"` source** covers four kinds of file:

- The root file, at either `<cwd>/CLAUDE.md` or `<cwd>/.claude/CLAUDE.md`.
- Rules in `<cwd>/.claude/rules/*.md`, together with `.claude/rules/*.md` in parent directories.
- `CLAUDE.md` files in directories above `cwd`, which are read at session start.
- `CLAUDE.md` files in subdirectories of `cwd`, which are read on demand.

**The `"local"` source** brings in `<cwd>/CLAUDE.local.md` and any `CLAUDE.local.md` in parent directories.

**The `"user"` source** reaches into the home directory for `~/.claude/CLAUDE.md` and for the rules in `~/.claude/rules/*.md`.

Each file is tied to one source, so the list you pass decides what the agent sees. With `settingSources: ["user", "project"]`, the agent gets the home-directory instructions and the project's instructions, but no `CLAUDE.local.md`, because `"local"` is absent. With `settingSources: ["project"]`, the personal `~/.claude/CLAUDE.md` stays out as well. Leaving the option off entirely is equivalent to `["user", "project", "local"]`.